A computer science student writing her first add-on for Zoom's email view gets an error about a variable being declared twice, even though she is sure she named it only once. The line in question is `let zoomSdk`.

The cause is the Zoom Apps SDK itself, the library used to build apps that run inside the Zoom client. It defines `window.zoomSdk` globally, so her own `let zoomSdk` collides with a name that already exists and triggers a redeclaration error. The Zoom Mail reference in the partner-built Zoom plugin for Claude, kept in Anthropic's knowledge-work-plugins repository, flags this in a comment marked IMPORTANT and picks a different variable name:

```javascript
// IMPORTANT: Do NOT declare "let zoomSdk" - causes redeclaration error
// The SDK defines window.zoomSdk globally
let sdk = window.zoomSdk;
```

She renames her variable to `sdk` and calls the SDK's methods through it.